`--matter` mode of the `/chronology` skill, from the litigation-legal plugin in Anthropic's claude-for-legal repository, adds two items to the context Claude is told to load. The first is the matter's own file, where `[slug]` is the matter's identifier:

```
~/.claude/plugins/config/claude-for-legal/litigation-legal/matters/[slug]/matter.md
```

It supplies the case theory, key facts, key dates and the pivot fact, which is used for significance tagging. The second is the default matter folder pattern from the plugin's CLAUDE.md configuration, which shows where the documents for that slug are kept.